`agent_with_overrides` is a form of the `agent` parameter used when creating a session in Claude Managed Agents (beta). It modifies selected parts of an agent's configuration, and the modification lasts for that single session. Typical uses are testing a different model or giving the agent one extra tool. Agents are versioned resources, and this form makes such experiments possible without producing a new agent version.